**If I add `behavesAs` to an alias, won't Claude Desktop send that model ID to my gateway instead and break my routing?**

Your routing stays intact. In Claude Desktop on third-party (3P), `behavesAs` (version 4.29.0 or later) names the Claude model behind an unrecognized ID, but the app still sends the entry's `name` to your provider.

```json
{ "name": "acme-claude-sonnet", "behavesAs": "claude-sonnet-5" }
```

With this `inferenceModels` entry, the gateway receives `acme-claude-sonnet`. Through an LLM gateway, sessions also assume the context window of the named model, here Claude Sonnet 5, which has a native 1M window. Make sure that the model behind the alias accepts requests that large; otherwise requests past its real limit fail at your provider.